**Q: When did Anthropic announce that you could hand Claude tasks by voice? I remember reading about it but can't place the date.**

Anthropic announced it in the Claude changelog entry dated December 11, 2026, titled "Give Claude tasks in voice mode." The entry marked the feature as a beta. It described a new ability in Claude's voice mode: you can ask Claude to make or update documents, presentations, and spreadsheets, and you can keep talking while it works. The changelog filed the entry under the product Claude and the feature Voice, with Individual and Team as the account types. At announcement, the beta covered the Pro, Max, Ultra, and Team plans.